**Choosing a session mode by durability when migrating to the Claude Agent SDK**

How long a conversation has to last decides which Python Claude Agent SDK session mode replaces an OpenAI Agents SDK one. History that only needs to stay in memory is handled by keeping a single `ClaudeSDKClient` open, which replaces calling `result.to_input_list()` and re-sending. A conversation that must outlive a process restart uses a transcript saved on the local disk rather than on a server. That mode is `resume=session_id`, and it takes the place of OpenAI's server-side `conversation_id`.